A freelancer-invoicing app asks Claude three separate things about every client agreement, and its Python code uploads the same `contract.pdf` before each one.

One upload is enough. The Files API returns an ID, and that `file_id` can be referenced in separate Messages API calls:

```python
uploaded = client.files.upload(
    file=("contract.pdf", open("contract.pdf", "rb"), "application/pdf"),
)

for question in ["What is the rate?", "When is payment due?", "Who owns the work?"]:
    response = client.messages.create(
        model="claude-opus-5-6",
        max_tokens=16000,
        messages=[{
            "role": "user",
            "content": [
                {"type": "text", "text": question},
                {"type": "document", "source": {"type": "file", "file_id": uploaded.id}}
            ]
        }],
    )
```

Each question is its own request, made of a text block and a `"document"` block. Reuse removes the repeated upload, though content used in messages is still billed as input tokens, and a message that references an expired file fails. The Files API needs SDK 0.124.0 or later and is unavailable on Amazon Bedrock and Google Vertex AI.